Imagine that a Claude batch has ended and only a handful of its requests were declined by a safety classifier, shown by the stop reason `refusal`. Placing them in another asynchronous batch would mean waiting for that batch as well. To skip the wait, retry this small set on the other model with ordinary, direct Messages API requests.